**"We don't run code here, so can this tool go?"**

While tidying a drone mapping service, an engineer notices that the Messages API request for flight reports includes the code execution tool. The reporting package that the request uses is nearly all written guidance, so she proposes deleting the tool.

The tool has to stay. The package is an Agent Skill, a bundle of instructions, metadata, and optional resources, and with the Messages API, Skills run inside the code execution tool's container. A request that uses Skills therefore has two parts:

1. The code execution tool, which provides the container that the Skills run in.
2. A `container.skills` list, in which each Skill appears with its `type` and its `skill_id`.

If the service later adds a second Skill for survey summaries, that Skill gets its own entry in `container.skills`, again with `type` and `skill_id`.